While wiring a game studio's dialogue generator on Compute Engine to the Claude API, a developer decodes the token his VM received from Google. The service account's address is missing from it, although the rule he wrote on the Anthropic side matches on that address.

He is using Workload Identity Federation (WIF), where a Google identity token is exchanged for a short-lived Claude API access token according to a federation rule. His metadata server request left out `format=full`, the parameter that makes the token carry the `email` claim. The corrected request is:

```text
GET http://metadata.google.internal/computeMetadata/v1/instance/service-accounts/default/identity?audience=https://api.anthropic.com&format=full
Metadata-Flavor: Google
```

The other query parameter deserves a check as well. `audience` should be the audience registered on the Anthropic side, such as `https://api.anthropic.com`, which is the value in the `audience` field of the rule's `match` block. With both parameters set, the token includes the `aud` and `email` values that the rule compares.